Only 2 tokens separate the `tool_choice` settings on Claude Opus 4.1, Claude Opus 4 and Claude Sonnet 4: 313 tokens for `auto` or `none`, 315 for `any` or `tool`. (These three models are retired, except on certain cloud platforms.) The gap is 92 tokens on Claude Opus 4.6 and Claude Sonnet 4.6 (497 versus 589), and also on Claude Opus 4.5, Claude Haiku 4.5 and Claude Sonnet 4.5 (496 versus 588), the last of which is retired except on Amazon Bedrock (bedrock-runtime). With at least one tool provided, these counts measure the Claude API's automatically included tool use system prompt.